**I work in data operations and I'm curious: how much record-keeping sits behind one ton of carbon removed by Charm Industrial?**

According to Anthropic's case study on Charm Industrial's use of Claude, each ton of carbon removed involves tens of thousands of data points, spread across dozens of different systems and hundreds of components. Kevin Niparko, Head of Product at Charm Industrial, described the range: "We collect everything from meter readings on our pyrolyzers to truck scale tickets, all of which must be meticulously tracked and verified for carbon credit certification." Pyrolyzers are the machines that Charm uses to convert biomass into bio-oil. A carbon credit, in Charm's business, is a verified certificate for one ton of CO₂ permanently removed from the atmosphere.